A deputy chief information officer asks a new staff member a simple question: which part of the Claude setup stands for the agency as a whole, and who runs it? The staff member has so far seen only the group that her own office belongs to.

In Claude for Government, the answer is the tenant. The tenant is the top level of a three-level hierarchy, above organizations and users, and it represents the agency's overall deployment. A short list of people called tenant administrators manages it. The office group that the staff member knows is an organization, which sits one level below the tenant and has its own owners and members. In the Claude for Government portal, the Tenant view is available to tenant administrators, and holding that position is separate from a person's role inside an organization.